Sending an arithmetic question to `claude-opus-5-6` from PHP, with the SDK executing any tool call and returning its result to Claude, needs a client, a request and a plain `foreach`. The client is `new Client()` from `Anthropic\Client`, and the model is `Model::CLAUDE_OPUS_5_6`. The request that lists the tools is made through the Claude API's beta tool runner, `$client->beta->messages->toolRunner`. Below, `$calculateSum` is a `BetaRunnableTool` built earlier.

```php
use Anthropic\Client;
use Anthropic\Beta\Messages\BetaTextBlock;
use Anthropic\Messages\Model;

$client = new Client();

$runner = $client->beta->messages->toolRunner(
    maxTokens: 1024,
    messages: [['role' => 'user', 'content' => "What's 48 + 19?"]],
    model: Model::CLAUDE_OPUS_5_6,
    tools: [$calculateSum],
);

foreach ($runner as $message) {
    foreach ($message->content as $block) {
        if ($block instanceof BetaTextBlock) {
            echo $block->text, "\n";
        }
    }
}
```